**Bota: a recordings plugin on the Claude marketplace**

Bota is a plugin listed on the Claude marketplace, where its one-line summary reads "Search, read and play back your Bota recordings and transcripts in Claude". The material it works with comes from the user's Bota device, and the listing names three kinds of recording: meetings, calls and conversations that happen away from the desk. The plugin is the link between those recordings and Claude.

The listing describes using it as a matter of asking questions. A user can ask what was decided, who said what, or what came out of last week's meetings. Two properties of the search are stated. The first is its scope, which is the user's whole recording history. The second is its method: the listing says that it matches by meaning, not just exact words, so a question does not have to repeat the phrasing that was spoken. An answer also arrives with the recording it came from, which tells the user where the information originated.

The plugin supplies Claude with five tools, named on the listing as follows:

1. `fetch`
2. `list_recordings`
3. `search`
4. `get_recording_media`
5. `get_recording_audio`

Two of the five names, `get_recording_media` and `get_recording_audio`, share the prefix `get_recording_`. The other three are `fetch`, `list_recordings` and `search`.